"Claude for Nonprofits: An Admin's Guide to Data Handling and AI Policy", Anthropic's on-demand webinar for nonprofit admins, provides answers in writing about how Claude handles a nonprofit's data. The answers cover both the Team and Enterprise plans. They come with links to public pages, which the nonprofit's ED (executive director), board or counsel can check.